Claude for iOS normally suggests using one of the device's apps through a card or prompt in the conversation when it determines that this would help. If it isn't offering to do so, there are three fixes. First, make sure the latest version of the Claude iOS app is installed, updating it from the App Store. Second, make the request more specific, for example "Add a weekly team standup every Monday at 9 AM." Third, restart Claude for iOS and try again.